The project-artifact skill (anthropics/claude-plugins-official) names two commands for a pull request that receives its own write-up on a project status page:

```bash
gh pr view <n> --json body
git log --oneline <base>..<branch>
```

The first returns the PR body, from which Claude draws the narrative of what landed and how it was verified. The second is needed only if the write-up will show a commit table.